**Maximizing simultaneous calls safely**

Four rules make up the instruction that lifts Claude's latest models from a high rate of parallel tool calling to roughly 100 percent. Independent calls go out together for speed and efficiency, so 3 files mean 3 parallel reads. Parallelism is maximized wherever possible. A call whose parameter values come from an earlier call runs after it, sequentially. Missing parameters are never guessed or filled with placeholders. Anthropic's sample prompt wraps these rules in a `<use_parallel_tool_calls>` tag. For long agent loops on Claude Fable 5.1, the text is sent after every round of tool results, in a turn-scoped system message.